**Q: We're on the Team plan and I need to get 30 people into my Claude project. Do I have to add them one at a time?**

No. On Team and Enterprise plans, open the project and click the "Share" button to the right of the project name. You can add individuals by name or email, or paste a list of email addresses to share in bulk. Those people receive an email notification and find the project in their "Shared with you" tab.

If the project is meant for the whole company, share it with "Everyone at [your organization]" instead. That option makes the project discoverable in the "Organization" tab.